Model support for the Claude Platform web search tool spans five families:

- Claude Fable 5.2, 5.1 and 5
- Claude Mythos 5.2, 5.1, 5 and Mythos Preview
- Claude Opus 5.6, 5.5, 5, 4.8, 4.7, 4.6 and `claude-opus-4-5-20251101`
- Claude Sonnet 5.6, 5.5, 5 and 4.6
- Claude Haiku 5.5 and `claude-haiku-4-5-20251001`

Dynamic filtering, the code-based filtering of search results, is narrower: it is available with Claude 4.6 and later models and Claude Mythos Preview.